The `display` option of the `thinking` object decides whether Claude Haiku 5.5 returns readable thinking. By default, every thinking block from this model has an empty `thinking` field and carries only a `signature`. Setting the option to `summarized` brings back summarized thinking, matching what Claude Haiku 4.5 returns:

```json
"thinking": { "type": "adaptive", "display": "summarized" }
```